Someone who needs to be in two Zoom meetings simultaneously can usually use two devices, and operationally that is the simplest route. A desktop app can run as two separate processes instead. On the web, two separate browser profiles or containers can serve, provided the environment supports them. These three choices are given under "Practical Options (What Usually Works)" in the Zoom plugin's meeting-sdk reference on multiple meetings, in the repository anthropics/knowledge-work-plugins.